# Timeline of a Tag-Mode Run in Claude Code Action

This sequence follows Claude Code Action (`anthropics/claude-code-action`) in tag mode, the mode in which Claude answers an `@claude` mention on an issue or pull request. Stages 1 to 4 are orchestrated by the single entrypoint, `src/entrypoints/run.ts`.

**Stage 1, prepare.** This stage covers auth, permissions, the trigger check, and branch and comment creation. For GitHub, code in `src/github/token.ts` prefers a user-provided `github_token` input and otherwise uses the default GitHub App OIDC token, which is obtained early. `anthropic_api_key` and `claude_code_oauth_token` play no part in GitHub auth, since they are for the Claude API. `prepareTagMode()` from `src/modes/tag/` assembles the prompt: `src/github/data/fetcher.ts` fetches the GitHub data, `src/github/data/formatter.ts` formats it as markdown, and `createPrompt()` writes it to a temp file. The prompt holds the issue or PR body, comments, diff and CI status. In agent mode, `prepareAgentMode()` from `src/modes/agent/` would be called instead, and the user's prompt would be written directly.

**Stage 2, install.** The Claude Code CLI is installed.

**Stage 3, execute.** Claude runs through `base-action/` functions, which are imported directly and not started as a subprocess. What Claude sees is the prompt from stage 1, and for that reason CLAUDE.md ranks prompt construction as the action's most important part.

**Stage 4, cleanup.** The tracking comment is updated and the step summary is written.

**Outside `run.ts`.** Revoking the GitHub App token and cleaning up SSH signing are separate `always()` steps in `action.yml`. Placed inside `run.ts`, they would not run if the process crashed.